**If our Slack defaults, workspace and channel all have Claude Tag instructions, what text does Claude end up with, and in what order?**

Claude gets all three. The `instructions` setting in the Claude Tag API (beta, Claude Enterprise only) combines levels instead of picking the nearest one. Each level's text is joined, broadest first, with a blank line between. Suppose the organization's Slack defaults say "Be concise.", the workspace says "Use metric units." and the channel says "Link the ticket." The value that applies is:

```
Be concise.

Use metric units.

Link the ticket.
```

You therefore don't need to copy workspace text into a channel. When no level has any instructions, the value is `null`.